Dependency versions are frozen until the end of the season at a company that writes match recaps for amateur football leagues. Meanwhile a newer Claude model and a newer preview header have appeared, and the installed Java library has a constant for neither.

The freeze doesn't block them. Enum-like classes in the Anthropic Java SDK are open rather than closed Java `enum` types, and each has an `of(String)` factory method that takes any string:

```java
import com.anthropic.models.beta.AnthropicBeta;
import com.anthropic.models.messages.Model;

Model model = Model.of("some-new-model");
AnthropicBeta beta = AnthropicBeta.of("some-new-beta-2026-01-01");
```

Both strings above are placeholders for the real model name and beta header. The `Model` goes to `.model(...)` and the `AnthropicBeta` to `.addBeta(...)`. This route is meant for the wait until an SDK release includes the values. Typed constants are preferred afterward, since they bring auto-complete and deprecation warnings.